**Q: Before I lean on any dataset I like to poke at its structure and quality. Does the Yardi Matrix plugin for Claude have tools for that sort of thing?**

Five of the tools in the Yardi Matrix plugin have names that concern the data itself and how to query it:

```
get_dataset_summary
validate_data_quality
get_schema_info
get_query_guidance
search_data_types
```

They are the first five entries in the tool list of the plugin's Claude marketplace listing. Going by the names, their subjects are dataset summaries, data quality, schema information, query guidance and data types. The listing gives names only, with no parameters or per-tool descriptions. It describes the plugin as a whole as "Real estate market intelligence from Yardi Matrix."